`@"..."@` and `@'...'@` are the two PowerShell here-string forms, or multi-line text literals, used on Windows in the MCP tunnels quickstart for Claude Platform (research preview). The double-quoted form holds the proxy config, which contains `$env:TUNNEL_DOMAIN`. The single-quoted form holds `docker-compose.yaml`. Each is piped to `Set-Content -NoNewline -Encoding ascii -Path <file>`. The proxy config is written like this:

```powershell
@"
listen_addr: ":8080"
tunnel_domain: $env:TUNNEL_DOMAIN
tls:
  cert_file: /data/tls.crt
  key_file: /data/tls.key
routes:
  echo: http://hello-mcp:9000
"@ | Set-Content -NoNewline -Encoding ascii -Path config/mcp-proxy.yaml
```